**How Cowork reaches local files from Claude Desktop**

Cowork, a workspace in Claude, works with local files when a task is started from the Claude Desktop app. Two points describe that access. First, Claude reaches the files through the app, and it does so while the app is open. Second, the files that Claude uses for the task are processed on Anthropic's servers. A bank statement and a chart of accounts used in a reconciliation started from Claude Desktop follow this path.